A substitute reads that students who finish early should start an extra activity, then searches the handouts and finds it printed nowhere. Anthropic's `k12-lesson-differentiation` skill has a cross-check aimed at this gap, and it tells Claude to run all checks and make no document until every item passes. Check O6, artifact alignment, runs in two directions. Going from plan to tier documents (the leveled student worksheets), Claude lists every task the teacher plan says students do: tier problems, the exit ticket, the anchor activity and anything assigned to "early finishers." Each task needs a printed student-facing block on at least one tier document. The anchor activity must be on all three, through `from_shared: anchor_activity`. A task that exists only as a description in the plan fails.